Logging out is one route by which a request meant for a self-hosted Claude Managed Agents server can reach `api.anthropic.com`. An activated profile is no longer used by `ant` CLI commands once `ant auth logout` has run, and a terminal lacking `ANTHROPIC_BASE_URL` is then exposed to that misrouting. A developer sets that variable to the server's URL and, to use the terminal login profile with any command outside `ant beta:worker`, passes `--profile cma-server`.